A science journalist is writing about companies that build their own AI for biology. She is curious whether such a company has any use for a general-purpose model made by someone else, and if so, for what.

EvolutionaryScale offers one answer. The company says it is building next-generation AI systems "to model the living world," and it also works with Anthropic's frontier models. According to EvolutionaryScale, those models accelerate its ability to do two things: reason about complex biological data, and translate that data into scientific insight. It says this helps it push the boundaries of what is possible in life science discovery. The statement appears on Anthropic's Claude for Life Science Teams page, and the journalist should attribute it to EvolutionaryScale as the company's own view.